A transcript write aimed at an object name that is already taken gets refused by S3 in a customer-held bucket set up for Enterprise Frontier Safeguards (EFS) on Claude Platform. The reason is that the transcripts role may call `s3:PutObject` under `transcripts/*` only when the request carries `If-None-Match`. The request also has to ask for SSE-KMS (`aws:kms`) and identify the CloudFormation stack's key by its full ARN, which puts every transcript under that key. These conditions apply to sessions with source identity `anthropic-efs-transcripts` (the label for the session's job) and are written in the statement `TranscriptsWritesNamingTheKey`.